**I'm new to this. IT asked me to confirm that my Claude Code is recent enough for our HIPAA setup. I use PowerShell, so is there a special command?**

No special command is needed. The same one works in Bash, Zsh, and PowerShell:

```bash
claude --version
```

It prints the Claude Code version that is installed. An installation supported under the HIPAA configuration (the Claude Enterprise organization setting for organizations with a Business Associate Agreement) shows `2.1.285 (Claude Code)` or a higher number. A lower number means that you need to update. Anthropic raises this minimum over time, so the required number can go up. If you also use the Claude Desktop app, it has its own minimum version, v2.19675.0.